**Local files, staged documents, or both**

A web form asking for an attachment can be fed from two places when Claude uses the browser use tool: the executor's own filesystem, listed in `paths`, and documents your application staged earlier, listed in `document_ids`. Every call must supply one or both and point at the file-input element by reference (`RefTarget`). The member is `file_upload`. It is off by default and best left off unless required; enabling it looks like this:

```json
{
  "type": "browser_toolset_20260801",
  "configs": { "file_upload": { "enabled": true } }
}
```